Triple Whale was, at the time of Anthropic's case study, transitioning from GPT-4 to Claude 3.7 across its systems, including the main MOI chat that handles thousands of daily analytics questions. Initially optimized for ecommerce and retail, the company planned to expand to broader industries. Anthony DelPizzo, Director of Product Marketing, said: "Our long-term vision is to expand beyond ecommerce and retail, powering more efficient growth for businesses in any vertical."